**Choosing the path for a file-based Claude Code policy**

On a Linux host or under WSL, a file-based Claude Code policy belongs in `/etc/claude-code/`. Windows machines take it in `C:\Program Files\ClaudeCode\`, and Macs in `/Library/Application Support/ClaudeCode/`. Administrators can distribute it with the same tools they already use to put files on their machines. In all three directories the file name is identical: `managed-settings.json`, which holds the settings the organization enforces.